An energy company is launching a solar-quote assistant in its own workspace, and the developer is unsure whether bucket-based storage is switched on per app, per request, or somewhere else. On Claude Platform on AWS and on Claude Models on Google Cloud (Anthropic managed), Enterprise Frontier Safeguards (EFS, in beta) is turned on for a workspace. During that same setup, the developer chooses the workspace's storage and its key. The storage is a bucket in the company's own cloud account, known as customer-owned storage, and the key is the encryption key that encrypts the bucket. The company creates both of them itself, so the developer has two decisions to prepare before setup: which bucket and which key this workspace will use.